A team building a legal research assistant already runs under an arrangement where its API data is not retained, and it wants Claude to look up and read web pages without leaving that arrangement. On the Claude API this is Zero Data Retention (ZDR), and the choice of tool version decides eligibility.

The basic versions of the two web server tools, which Anthropic runs on the developer's behalf, are ZDR-eligible: web search as `web_search_20250305` and web fetch as `web_fetch_20250910`.

```json
{
  "type": "web_search_20250305",
  "name": "web_search"
}
```

Versions dated `_20260209` and later add dynamic filtering, which applies filters to search results. Those versions are not ZDR-eligible in their default setup, because the filtering depends on code execution behind the scenes. The team can declare the two basic versions, and it should not assume that a move to a newer date keeps the same eligibility.